**One-shot and multi-shot prompting for Claude**

"One-shot" and "multi-shot" prompting are names for the practice of providing examples inside a prompt to Claude. Each example is a sample input/output pair: an input like the ones the task will involve, together with the response wanted for it. The pairs are there to guide Claude's responses. In a tweet sentiment prompt, one such pair is the input "Great game tonight!" with the output "Positive". Providing examples in this way is one of the most effective prompt engineering techniques.